**Background agents in Claude Code sometimes miss an exported proxy or certificate variable**

A proxy, CA path, or mTLS (mutual TLS) variable can reach Claude Code background agents on one occasion and silently fail to reach them on another, even though you exported it the same way. The deciding factor is which shell launched the process hosting those agents. An export counts only when it was made in the shell that performed that cold start. All terminals share this one host, the supervisor, and it takes on the environment of the first shell to start it.